**Q: I don't need a whole protocol yet. I just want to see which trials resemble my drug idea. Does the anthropics/healthcare clinical-trial-protocol skill have a lighter option?**

It does. Choose option 1, Research Only Mode, at the welcome prompt. In that mode the clinical-trial-protocol skill tells Claude to run only Steps 0-1: collecting the device or drug information, then researching similar trials, FDA guidance and published protocols. After Step 1 completes, Claude is to read the waypoint files (the skill's saved progress data), generate a formatted markdown summary and save it here:

```
waypoints/research_summary.md
```

The skill then has Claude display a completion message with key findings and offer you the choice of continuing to the full protocol or exiting.